# The Utility Patent Workflow in Infringement Triage

Anthropic's claude-for-legal repository includes an ip-legal plugin whose infringement-triage skill sets out a workflow for utility patents. The workflow presumes that the asserted patent's number has no `D`, `RE` or `PP` prefix. When the D-number branch for design patents applies, Claude is instructed to stop and not enter this workflow.

The analysis opens with a technically detailed description of the accused product, process or method, followed by identification of the patent or patents at issue. For each independent claim, Claude then builds a claim chart, a mapping of the claim's elements one at a time onto the accused product. Literal infringement comes first. The doctrine of equivalents (DOE) appears only as a flag, and so do indirect infringement, whether induced or contributory, and divided infringement.

Defenses follow in two groups. The invalidity group covers anticipation under § 102, obviousness under § 103, the written-description, enablement and definiteness requirements of § 112, and subject-matter eligibility under § 101 (*Alice* / *Mayo*). Known IPR or PGR outcomes, known prior art and known prosecution history are listed alongside them. The instruction for all of these is "Flag each; do not opine." The unenforceability group has three flags: inequitable conduct, prosecution laches, and assignor / licensee estoppel. Each of the three is marked attorney-only.

The last item is damages posture. It sets lost profits against a reasonable royalty, the latter under the Georgia-Pacific factors, and takes in marking, pre-suit notice and willfulness. The skill attaches a warning to willfulness: reading the triage may itself factor into that question, and it points to the willfulness note in the plugin's FTO (freedom-to-operate) skill.